Carta Healthcare chose its AI model with security as the deciding factor, according to Anthropic's case study on the company. Carta handles sensitive medical information, including protected health information, which requires rigorous data privacy controls. Claude's availability in Amazon Bedrock provided the confidence Carta needed, through data privacy protections and assurance that customer data wouldn't be used for model training.